To turn on a freshly provisioned M5Stack Cardputer-Adv, slide the switch on its right edge; that switch also shuts it off. No cable is needed for normal use, because an internal LiPo battery powers the unplugged board, and USB-C recharges that battery. The point at which the device works standalone is the `DONE` banner printed at the end of `m5-onboard go`. These instructions come from m5-onboard, the onboarding skill in the cwc-makers plugin of Anthropic's claude-plugins-official repository.